Placing an ONLYOFFICE Apps file manager, document editor or viewer inside a web app is done with the Embed SDK, which has the package name `@onlyoffice/docspace-sdk-js`. ONLYOFFICE Apps was previously called DocSpace. For this embedding work, the ONLYOFFICE Developer Tools plugin in the Claude marketplace includes an agent skill named `apps-embed-sdk`.